**`message.uuid` as a restore point in the TypeScript Claude Agent SDK**

`message.uuid` on a message whose `type` is `"user"` and that starts a turn is a file checkpointing restore point, the value later handed to `rewindFiles()`. Iterate the `query()` response with `for await` and save the first one:

```typescript
let checkpointId: string | undefined;
const response = query({ prompt: "Add doc comments to utils.ts", options: opts });

for await (const message of response) {
  if (message.type === "user" && message.uuid && !checkpointId) {
    checkpointId = message.uuid;
  }
}
```

Here `opts` includes `enableFileCheckpointing: true` and `extraArgs: { "replay-user-messages": null }`. Without that extra argument, `message.uuid` is `undefined` or missing.